**Blocking designs or decks from an import**

To stop designs from entering a device through a Claude Desktop on third-party (3P) import, an administrator sets `artifactsDesignEnabled` to `false`. For slide decks, the key is `artifactsSlidesEnabled`, also set to `false`. The value has to be explicit, since an omitted key blocks nothing. Other conditions also decide whether these items come in from a confirmed export file: `artifactsEnabled` needs to be `true`, and when tasks are off, either Chat must be on or users must be able to run Code sessions on the device. Imported items appear under **Artifacts**.